To get a C++ bot into a Zoom video session on Linux, four pieces of information are gathered first: the session's name, its password, a user name for the bot and a JWT. The video-sdk/linux skill of the partner-built Zoom plugin (anthropics/knowledge-work-plugins) stores them in `sessionName`, `sessionPassword`, `userName` and `token`. Those fields sit on a `ZoomVideoSDKSessionContext` from the Zoom Video SDK for Linux. Handing the context to the SDK object produces a pointer of type `IZoomVideoSDKSession*`, and the method that does this is `joinSession`.

```cpp
session_context.sessionName = "session-name";
session_context.sessionPassword = "password";
session_context.userName = "Linux Bot";
session_context.token = "jwt-token";
IZoomVideoSDKSession* session = video_sdk_obj->joinSession(session_context);
```